# Comparison: Claude for M365 storage on Windows, macOS, and the web

The Claude for M365 add-in keeps chat history and sign-in credentials in the browser storage of the webview that Office provides. Browser storage is keyed to an address, meaning the scheme, host, and port that serve the add-in. Each platform arranges this storage in its own way.

| | Windows | macOS |
| - | - | - |
| Store is split by | Signed-in Office account | Office app |
| Top level | The webview2 folder, with one folder per account | One sandbox container per app, with one folder per address |
| IndexedDB | A folder named after the add-in address | A folder with one SQLite file per database |
| Local storage | A Local Storage folder shared by every address | A LocalStorage SQLite file per address |

The last row is the main difference between the two desktop systems. Windows keeps local storage as one database for the whole browser profile, whereas macOS places it inside the folder for a single address.

The macOS split has a visible result. Because every Office app runs in its own sandbox container, Excel, Word, PowerPoint, and Outlook always keep separate chat histories on a Mac.

Office on the web is a third case. There the add-in runs in a cross-origin frame, so the browser classifies its storage as third-party. Tracking prevention, policies that block third-party cookies, and similar controls partition or evict that storage. Eviction happens on the browser's own schedule, so chat history in Office on the web should be regarded as temporary.